**When the CLI won't start, exits, or returns unusable output in the Claude Agent SDK**

An agent built on the Claude Agent SDK can fail because the Claude Code CLI never starts, because its process exits, because a tool call or result is large, or because structured output is missing. The symptoms that point to this set of four areas are `CLINotFoundError`, `CLIConnectionError`, `ProcessError`, `Claude Code process exited with code N`, `Claude Code returned an error result`, `CLIJSONDecodeError`, and `structured_output` being `None`. That last symptom is a value to check in the result, while the others are error names or message texts.